**Cutting Claude API spend without giving up quality**

A developer who wants a smaller Claude API bill and the same quality of answers should begin with the levers that cost no intelligence, which Anthropic calls free wins. The biggest one is prompt caching, the caching of repeated context. The advice to enable it does not depend on the workload or on which Claude model is running. In Anthropic's measurements it was usually the largest lever. It differs from levers such as model choice or effort, where a lower cost is paid for in intelligence.